**Thinking blocks are tied to the producing account**

A thinking block, the part of a response that holds Claude Sonnet 5.6's reasoning, is usable in two places: the account that generated it and any account linked to that one. Submit it from some other account and the API drops it. For stored conversations, the rule is to replay each one through its original account. Code migrated from Claude Sonnet 5, Claude Sonnet 4.6, Claude Sonnet 4.5, Claude Sonnet 4 or Claude Haiku 4.5 should be checked for this change.